The value `"ask"` in the `evaluated_permission` field marks a Claude Managed Agents tool call as paused until the client decides. It appears on `agent.tool_use` and `agent.mcp_tool_use` events in two situations: the permission policy is `always_ask`, or the policy is `auto` and no determination was made. A TypeScript loop over `client.beta.sessions.events.stream(session.id)` can cover both event types with one branch.

```typescript
case "agent.tool_use":
case "agent.mcp_tool_use":
  if (event.evaluated_permission === "ask") {
    // paused: answer with a user.tool_confirmation event
  }
  break;
```